Microsoft Foundry (hosted on Anthropic) and Claude Models on Google Cloud (Google managed) support the same models for interleaved thinking, the feature where Claude reasons between tool calls. On the Messages API, 17 models have the status Available on both platforms. Two more, Claude Opus 4.5 and Claude Haiku 4.5, are in beta and interleave only with the deprecated extended thinking and the beta.